**How many beta headers do Claude message threads need?**
*Some setups I've seen stack several headers, including a compaction one. I'm fairly new to this and can't tell which are mandatory.*

Just one is required: `message-threads-2026-08-12`. A beta header gives you access to experimental features and new model capabilities before they become part of the standard API. Message threads, which store a Messages API conversation on the server so that each turn uploads only new messages, are in beta on every model, so requests with `thread` need that header. The compaction header you saw may be `compact-2026-09-04`, which belongs to compaction on demand. You can still send it on a thread, but a request with `thread` returns a 400 error if it sets the `compaction` parameter.